Did one particular bucket pass its most recent check? For customer-owned storage in the Enterprise Frontier Safeguards (EFS) beta, the Admin API answers in `status.healthy`, for buckets that are `available` or `active`. A `false` there corresponds to **Failed last check** in the Claude Console, but `true` may outlast a failure. In the Python SDK, you get the bucket's record, called an External Storage, by passing its ID to `retrieve`, then read the status itself from `storage.status.type`:

```python
client = anthropic.Anthropic()

storage = client.beta.organization.external_storage.retrieve(
    "estrg_01SDCCSbTxrXDpWc1phhtcfK"
)

print(storage.status.type)
```